The founder of a three-person startup is building an AI assistant. Prospective customers keep asking whether it will work with their coding tools and their company's workflow platforms, and she cannot staff a separate integration for every request.

Her answer is to implement an MCP client. The Model Context Protocol (MCP) is an open standard in which AI assistants and agents act as clients and applications expose their tools and data through MCP servers. Once an assistant has an MCP client, it can connect to thousands of MCP-compatible applications and community-built MCP servers, ranging from specialized coding tools to enterprise workflow platforms, without a custom integration for each one. Anthropic describes this as a straightforward path for agents and chatbots to extend their capabilities.